Combining the advisor tool with async tools in the Claude Messages API works only if the advisor's own `model` supports async tools. You can resolve a mismatch by choosing a supporting advisor model or by dropping the advisor tool from `tools`. Neither edit is free of risk: with thinking blocks in `messages`, either one can fail the prefix check, and removal has further conditions. An unresolved mismatch returns status 400 with the text `cannot be used as an advisor in a request that uses async tools`.